On the server of a beekeeping cooperative sits `data.csv`, a season's worth of hive inspections. The Ruby developer wants an agent to study it, but so far the spreadsheet exists only on the cooperative's own disk.

With Claude Managed Agents, the first step is a file upload. In the Ruby SDK, load the `pathname` library, wrap the local path in `Pathname(...)`, and pass it as `file:` to the upload method in the beta namespace:

```ruby
require "anthropic"
require "pathname"

client = Anthropic::Client.new

file = client.beta.files.upload(file: Pathname("data.csv"))
puts "File ID: #{file.id}"
```

The value to keep is `file.id`. Attaching the file to a session (one run of the agent) is a separate step that takes this ID as `file_id`, either in the `resources` array of `client.beta.sessions.create` or through `client.beta.sessions.resources.add`.